`tools.agent_toolset_20260401.configs` is a read-only list in the Anthropic Terraform provider's `anthropic_beta_agent` data source, which retrieves a Managed Agents agent. Its nested schema has an attribute for each of eight tools: `bash`, `edit`, `glob`, `grep`, `read`, `web_fetch`, `web_search` and `write`. All eight are typed as Attributes and are read-only.